The `/architecture` skill, which creates Architecture Decision Records (ADRs) and evaluates system designs in Anthropic's Engineering plugin, lists "State constraints upfront" as its first tip for users. Its two examples are "We need to ship in 2 weeks" and "Must handle 10K rps". The reason given is that a constraint of this kind shapes the answer. The plugin is found in the anthropics/knowledge-work-plugins repository on GitHub.